**Q: I recall Invezgo's Claude connector having batch tools alongside its chart and intraday ones. Is that so, and what are they called?**

Your memory is correct. The Claude marketplace listing for Invezgo, which connects Claude to Indonesian stock market data, names three batch tools: `batch-intraday-data`, `batch-intraday-index` and `batch-order-book`. For charts, it lists `chart`, `chart-indicator` and `index-chart`. The intraday tools, which concern data from within the trading day, include `intraday`, `intraday-data` and `intraday-index`. Two of the batch names mirror intraday ones: `batch-intraday-data` echoes `intraday-data`, and `batch-intraday-index` echoes `intraday-index`. The listing describes all of the connector's tools as read-only.